During a Claude Code session, Claude often needs somewhere to put a helper script, an intermediate result or a draft that has no place in the project. Rather than using `/tmp`, it works in a directory that Claude Code provides for that one session. Creating, editing and reading files there doesn't trigger a permission prompt. This per-session directory for temporary files is called the session scratchpad.